Borders for a table generated with the `docx` JavaScript library belong on the cells, not on the `Table`. One way to avoid repeating the style is to write `{ style: BorderStyle.SINGLE, size: 1, color: "CCCCCC" }` a single time and reuse it for top, bottom, left and right:

```javascript
const tableBorder = { style: BorderStyle.SINGLE, size: 1, color: "CCCCCC" };
const cellBorders = { top: tableBorder, bottom: tableBorder, left: tableBorder, right: tableBorder };
```

Every `TableCell` then receives `borders: cellBorders`. Both the rule and this example come from `docx-js.md`, the docx skill tutorial in the resume-generator demo of anthropics/claude-agent-sdk-demos.